# Code review: summarizing Grep output in a Python Agent SDK app

A pull request added this helper to describe the output dict of `Grep`, the regular-expression search tool that Claude calls through the Python Agent SDK:

```python
def summarize(output: dict) -> str:
    if output["numFiles"] == 0:
        return "No matches"
    return f'{output["numMatches"]} matches in {output["filenames"]}'
```

**The zero check misfires.** `numFiles` is always 0 in `content` mode, so a search that returned many lines would be reported as empty.

**The keys belong to different modes.** `Grep` returns the same dict shape each time, but the optional keys depend on `output_mode`, and `mode` names the one used. `numMatches` is present in `count` mode, where `content` holds per-file counts. `filenames` is filled only in `files_with_matches` mode. `content` mode supplies the matching lines in `content` and their line count in `numLines`.

**The label "matches" is usually wrong.** `numMatches` counts matching lines. It counts individual matches when `multiline` is True and the pattern can match a line break.

**Partial results go unreported.** Totals from before `head_limit` and `offset` can appear as `totalFiles` (`files_with_matches` mode, Claude Code v2.1.208 or later) and `totalLines` (`content` mode, v2.1.210 or later). `timedOut` (v2.1.317 or later) is True when the search stopped early, so results may be incomplete.

The revised helper branches on `mode`:

```python
def summarize(output: dict) -> str:
    mode = output.get("mode")
    if mode == "content":
        text = f'lines: {output.get("numLines")}, total: {output.get("totalLines")}'
    elif mode == "files_with_matches":
        text = f'files: {output["numFiles"]}, total: {output.get("totalFiles")}'
    elif mode == "count":
        text = f'numMatches: {output.get("numMatches")}'
    else:
        text = "mode not reported"
    if output.get("timedOut"):
        text += " (may be incomplete)"
    return text
```